Marisol runs revenue operations at a software company. Her account executives (AEs) spend the night before each renewal call clicking through usage charts and old meeting notes, and they still get surprised on the call. She wants to learn how an agent could do that preparation.

The Account Intelligence Agent is a fitting place to practice. It is a breakout exercise in Anthropic's `anthropics/agent-sdk-workshop` repository, and its goal is a pre-renewal briefing agent. Before an AE walks into a renewal call, the agent reviews the account's usage, interaction history and risk signals, then tells the AE what they are walking into. The exercise works on four mock accounts, so Marisol would be studying the pattern rather than briefing her real customers. She starts it with:

```bash
./workshop breakout account-intelligence
```